**A Claude Tag path edit that doesn't show when comparing events**

*A teammate reworded a path pattern on a Claude Tag domain entry. I compared the Activity Feed rule events for that `rule_id`, as I do for host changes, and couldn't see the edit. Is my comparison broken?*

Your comparison is probably fine. Comparing `ccr_agent_proxy_rule_created` and `ccr_agent_proxy_rule_updated` events doesn't show an edit to the text of a path pattern or path prefix. Rule events never hold that text. They give `path_pattern_count`, which is only the number of patterns.

For the current text, read the domain entry, or read the credential if the paths belong to a Bundle credential. A read-only credential is the exception, because its paths appear only in claude.ai. The Claude Tag API is in beta and limited to Claude Enterprise organizations.